`409 skill_name_taken` is an error returned by `POST /v1/organizations/plugins/{plugin_id}/versions`, the create-version endpoint of the Claude Enterprise Plugins API. It means that the plugin is in the library marketplace and that the uploaded version adds a skill whose name is already an organization skill's name. Two fixes exist: rename the skill in the upload, or remove the organization skill in claude.ai.